The plan summary reads "40 to add", and an engineer at a parcel-locker company is about to approve it because the list of resources looks reasonable. It is the first run of `customer-bucket-setup-gcs.tf`, the Terraform file that creates the Google Cloud Storage bucket for customer-owned storage in Enterprise Frontier Safeguards (beta).

The answer here is `no`. On the first `terraform apply`, type `yes` at `Enter a value:` only when the plan shows exactly:

```
Plan: 42 to add, 0 to change, 0 to destroy.
```

For any other summary, answer `no`, download the file from the Claude Console again so that it overwrites the old copy, and rerun both `terraform init` and `terraform apply`. If the new plan shows the expected line, approve it. If it still differs, contact your Anthropic account team. The check against 42 is for the first apply.